**Quality control (ICH E6 Section 1.47)**

Quality control (QC), under ICH E6 Section 1.47, means "The operational techniques and activities undertaken within the quality assurance system to verify that the requirements for quality of the trial-related activities have been fulfilled." ICH E6 is the International Conference on Harmonisation guidance on Good Clinical Practice. The definition is cited in a footnote of the clinical trial protocol template that comes with the clinical-trial-protocol skill in Anthropic's anthropics/healthcare GitHub repository.